The prototype lane of `/scaffold-commerce-agent`, in the commerce-builder Claude Code plugin, applies when the user says prototype or demo. It asks only questions 1, 2, and 10 (role, language, and domain), plus where the data is; a CSV or JSON export counts as an answer. Every other question takes its default, and the console serves as the shell. Its reading list is shorter too: the role's `backend.py`, `types.py`, `config.py`, and mock, along with these two files:

```
docs/backends.md
examples/retail/api/agent_config.py
```